**`user_profile.enforcement_action_opened` and `user_profile.enforcement_action_resolved`**

`user_profile.enforcement_action_opened` and `user_profile.enforcement_action_resolved` are organization webhook event types (Claude API, beta) about enforcement actions: Anthropic restricting or banning one of your user profiles, and that restriction or ban ending. You can list both in an endpoint's `enabled_events`, but Anthropic doesn't send either of them. To learn the current enforcement picture, list your user profiles by enforcement status. Any profile that doesn't appear in those lists has no open action against it.